**Is the warning about when to run strict tool calls only for the newest models?** *I was told to ignore the mismatch and streaming parts of the strict tool use guide because we run Claude Fable 5.*

Ignore most of those parts, but keep the warning. Strict tool use means tools marked `strict: true`. In Anthropic's guide to it, "When a call doesn't match" and "Streaming strict tool calls" describe only models later than Claude 5.5, so they don't explain behavior on Claude Fable 5, Claude Mythos Preview or other models numbered 5.5 or lower.

The warning there about when to run tool calls is the exception, and it applies to all models. Related troubleshooting advice also holds on Claude Fable 5: run tools only when `stop_reason` is `tool_use`.